**Q: I broke the general lemma behind a proof with a counterexample, yet the final result still checks out numerically. What now?**

Look for hidden structure. Pattern 40 of the math-olympiad plugin's verifier_patterns.md, "One-line-proof-too-clean", covers this case: when the general lemma dies but the specific conclusion survives numerically, the objects at hand have some structure that the lemma did not capture. The verifier should find it, because the real proof goes through that structure and not through the false lemma.

In the pattern's example, the lemma "rank depends only on monomial support" is false in general, and the hidden structure turned out to be the factorization sgn(π) = f(S)·g(T), which is what makes the specific case hold.